**Verification prompt for the Claude Tag PagerDuty connector**

The access question below is the way to verify a PagerDuty connection in Claude Tag:

```text
@Claude what can you access from this channel?
```

Claude answers with a list, and PagerDuty appears in it once the connector is live. Two conditions apply to the test: ask in a channel where the PagerDuty connector is on, and ask in a new thread.